**Claude's commits arrive, but the tests never start**

Mei maintains a Python library and runs Claude in GitHub through her cloud account. To skip installing anything, she used the token GitHub supplies automatically. Claude's commits appear, yet her test pipeline stays silent on them.

This follows from her identity choice. The Claude Code GitHub Action pushes commits and posts comments through a GitHub identity, and with a cloud provider (Amazon Bedrock, Google Cloud's Agent Platform or Microsoft Foundry) the person setting it up picks one of three:

* the official Claude GitHub App, installed on the repository
* a custom GitHub App
* GitHub's automatic `GITHUB_TOKEN`

`GITHUB_TOKEN` requires no app to create or install, but GitHub does not trigger CI workflows on commits made with it. Mei can switch to one of the two app options, for instance by installing the official app from https://github.com/apps/claude.